**Anything between prose and a fixed script in an Agent Skill?**

*Reports. Same general shape each time, but format and charts change per request.*

Yes: medium freedom, which means giving Claude pseudocode or a script with parameters. It fits when a preferred pattern exists, some variation is acceptable, and configuration affects behavior, and your reports meet all three conditions. In the Skill's `SKILL.md` file it can look like this Python template:

````markdown
## Generate report

Use this template and customize as needed:

```python
def generate_report(data, format="markdown", include_charts=True):
    # Process data
    # Generate output in specified format
    # Optionally include visualizations
```
````

The function outline carries the preferred pattern. The `format` and `include_charts` parameters carry the configuration, and "customize as needed" tells Claude that variation is allowed.